**Thinking and redacted thinking blocks in transit**

Both thinking blocks and redacted thinking blocks, the two kinds of block that thinking can add to a Claude API response, have defined behavior for moving between the API and an application. On the way out, Claude Platform specifies how they stream. On the way in, it specifies how an application sends them back. Neither direction is left to guesswork, so code that reads a stream and code that builds a later request each have a documented procedure to follow.